A status number means different things depending on which Zoom Meeting SDK for Web Client View event delivered it. For breakout rooms, 2 is InProgress, 3 is Closing and 4 is Closed; those values come from `onRoomStatusChange`. For the connection to the meeting, 1 means connecting, 2 connected, 3 disconnected and 4 reconnecting, and that scale is read from `data.status` in the `onMeetingStatus` event.

```javascript
ZoomMtg.inMeetingServiceListener('onRoomStatusChange', (data) => {
  // status: 2=InProgress, 3=Closing, 4=Closed
  console.log('Breakout room status:', data);
});
```